**Q: I'm new on the analytics team and just inherited a table nobody documented. Is there something in Claude Cowork that can tell me what's actually in it before I start querying?**

The `/explore-data` skill is built for that. It comes with the Data plugin for Claude Cowork, and its job is to profile a table and summarize what the table contains. When you move on to a specific business question, the same plugin's `/write-query` skill reads the warehouse model, writes the SQL and answers the question. If your admin manages plugins, the Data plugin may not be available to you yet.